"How long until the old credential is fully dead?" The head of IT at a ferry operator needs a best and a worst case for an incident runbook covering the timetable MCP servers that Claude reaches through an MCP tunnel in Claude Enterprise. A draft gives only one figure: five minutes.

Two figures belong there. The credential is the tunnel's connect token, which a cluster or host uses to connect to Anthropic. Once an Owner revokes it, it can't open new connections, and its open ones normally end within about 5 minutes. During an outage of Anthropic's token check, they end within 1 hour.

The runbook should list 1 hour as the outage case and note that the token's holder can take requests until the connections end. It should also tell the team not to wait: check the certificates and tokens, then deploy new connect tokens.